**Extended thinking's two restrictions and what replaces them**

Extended thinking (`thinking.type` of `"enabled"`) places two limits on Claude API requests, and both change under adaptive thinking (`"adaptive"`).

| Case | Extended thinking | Adaptive thinking |
| --- | --- | --- |
| Final assistant turn | Has to open with a thinking block | May open with any block |
| Forced tool use | Error | Varies by model |

The first limit disappears entirely. The second does not turn into a blanket permission: the outcome of forcing a tool call is determined by which model receives the request.